**I run outreach in FINNY, and I assumed the Claude connector would only give me a headline number, like total messages sent for a campaign. Is that all it reports?**

No, it reports more than a single total. The FINNY connector for Claude lets you review a campaign's results as FINNY's own campaign page shows them. That covers the people contacted or scheduled, along with messages sent, opens, replies, clicks and social connections. Rates are also broken down in two ways, by channel and by step. You ask for these results in plain language, for example by naming a campaign and asking how its replies compare across channels. The connector's tool list includes `get_campaign_performance`.